**Two Anthropic products: Claude paid plans and the Claude Console**

Anthropic offers Claude through two separate products, each designed for its own purpose. One is a paid Claude plan, which is a subscription. The other is the Claude Console, which is a developer platform. Use of the Claude API is billed separately from the subscription.

*Claude paid plans.* A subscriber to a paid plan has access to Claude on the web, on desktop, and on mobile. Paid plans also bring enhanced features, such as more usage and priority access during high-traffic periods. What the subscription improves is the chat experience, meaning the conversations a person has with Claude in those places.

*The Claude Console.* Developers go to the Console for API keys and for access to Claude models. Its purpose is building: applications and integrations that use Claude models through the Claude API.

*How billing follows the split.* Since a subscription serves chat and the Console serves development, paying for one is not the same as paying for the other. A paid Claude subscription enhances chat, and the Claude API is billed on its own. One qualification belongs with this rule: Claude Max, Ultra, and Team plans include monthly credits for the Claude API.

**Review question.** Which product provides API keys?

**Answer.** The Claude Console provides them, along with access to Claude models for building applications and integrations.